Hosting your own container for Claude Managed Agents brings bash, file operations and code onto your infrastructure, but web searches and page fetches do not move with them. Those requests are made from Anthropic's servers whether the environment's `config.type` is `"cloud"` or `"self_hosted"`. Control over them lives in the agent toolset: disable `web_search` and `web_fetch`, or narrow what they reach with `allowed_domains` or `blocked_domains`.